**Q: I'm the buyer who'd receive this. What's in the quote package that the Claude for Manufacturing supplier escape chain puts together, and could it go out without me seeing it?**

In step 4 of the supplier-escape-to-alternate-source chain in Anthropic's Claude for Manufacturing plugin, the `supplier-quote-request` skill builds the request for quote (RFQ) package for an alternate source. It has five parts:

- the drawing and specification at the verified current revision
- the demand picture
- the quality clauses
- the commercial terms
- a response schedule that forces comparable bids

On your second question, the chain has an approval point called Gate 2, placed before step 4 sends. It holds that nothing goes outbound to a supplier until a person releases it.